Retrieve API Key (`GET /v1/organizations/api_keys/{api_key_id}`) belongs to Anthropic's Admin API, and an Admin API key is required to call it. The endpoint returns information about one API key in your organization, found by its ID. Two keys are therefore involved in each request: the Admin API key that authenticates the call, and the key being looked up, which is identified by `api_key_id` in the path.